When participants leave one arm of a trial differently from another, the missing data may be informative. Checking for this involves a Kaplan-Meier and log-rank comparison of time to discontinuation, plus a table of dropout reasons. Gaps in covariates get either complete-case analysis, when only a few values are absent, or multiple imputation. The write-up then states the patterns of missingness, the number and percentage missing, reasons in each arm, what the sensitivity analyses showed and how conclusions are affected. These are the missing-data instructions of the clinical-trial-protocol skill in Anthropic's anthropics/healthcare GitHub repository.